**Q: We're a systems integrator with no software product. Do we have to build a plugin to show up in the Claude Marketplace?**

You don't. Firms that offer consulting or systems integration have their own path: they join the Claude Partner Network, and that is how they appear in the Claude Marketplace. Anthropic's September 23, 2026 announcement says that Claude customers can then find and connect with those firms in the marketplace. Creating a connector or plugin is a separate path, meant for companies building for teams that use Claude. Accenture, Boston Consulting Group and Deloitte are the examples that Anthropic gave of partners from the Claude Partner Network.